Custom tests drawn from real Japanese business operations, used in place of standard industry benchmarks, decided which model would power a specialized terminology review system for Japanese business documentation. Several AI models are compared this way so that each task gets the one that fits best. Anthropic's case study reports that Claude in Amazon Bedrock was chosen through this evaluation, which is the method of Nomura Research Institute (NRI).